Some Claude Managed Agents applications need the whole agent to halt until a person approves or denies a tool call. Those sessions should be created without async tools, the feature that lets an agent keep working while calls run. The reason is that an approval under async tools pauses its own call and not the agent. Apart from this case and a few others, such as an unsupported model, new sessions and deployments should normally turn async tools on.